**Q: I took the `auto` permission policy in Managed Agents to mean tools never stop to ask. For my unattended overnight Python job, can I just approve whatever pauses?**

No on both counts. Under the Claude Managed Agents `auto` policy, a tool call can still pause for your approval. The policy is set like this on the agent toolset passed to `client.beta.agents.create` in the Anthropic Python SDK:

```python
toolset = {
    "type": "agent_toolset_20260401",
    "default_config": {"enabled": True, "permission_policy": {"type": "auto"}},
}
```

The loop in your application that reads the session's event stream is what answers a paused call. When nobody is watching the run, as in your overnight job, that loop should answer `deny`. Never write it to answer `allow` to every paused call.